**What's the command to get an auth link for a claude.ai connector when I'm working over Remote Control?**

Use `claude mcp login`, followed by the connector's name in quotes. It has to run in a terminal on the machine where the Claude Code session lives, and an SSH session counts. For the Slack connector:

```bash
claude mcp login "claude.ai Slack" --no-browser
```

The command outputs a claude.ai link and then exits. Open that link in your browser and finish authorizing on claude.ai. This route exists because the `/mcp` panel isn't available from the Claude mobile app or the web when a connector needs authentication in a Remote Control session.